**Q: Won't a freshly opened Claude Managed Agents stream replay the session from the start? I figured reconnecting in PHP was just reopening it.**

It won't. The event stream delivers only events that occur after it opens, so anything earlier has to come from the listed history. Reconnecting mid-session combines the two in this order: open the stream so that it buffers, list the past events, then tail the live stream while dropping duplicates.

```php
$streamingClient = new GuzzleHttp\Client(['stream' => true]);
$stream = $client->beta->sessions->events->streamStream(
    $session->id,
    requestOptions: ['transporter' => $streamingClient],
);

$seenEventIds = [];
foreach ($client->beta->sessions->events->list($session->id)->pagingEachItem() as $event) {
    $seenEventIds[$event->id] = true;
}

foreach ($stream as $event) {
    if (isset($seenEventIds[$event->id])) {
        continue;
    }
    $seenEventIds[$event->id] = true;
    // handle the event; break on an idle status other than requires_action
}
$stream->close();
```

Paused tool calls found in the history still need answers.